**Q: I work mostly with decisions from top courts, and a colleague told me Legal Data Hunter has those alongside EU law. Is she correct?**

She is, going by the plugin's listing in the Claude marketplace. Legal Data Hunter describes three kinds of material in its database. The first is EU consolidated law. The second, which matches your work, is case law from supreme and constitutional courts. The third is official doctrine. Legal Data Hunter says this content comes directly from official registries, and two courts appear among the ones it names: the Bundesgerichtshof and the European Court of Human Rights. EUR-Lex, Légifrance, BOE and RIS are also on its list of registries.